To have claims in an answer cited automatically, a user places the relevant source documents in Claude's context window and then queries the model. Claude attaches citations to the claims in its output that it inferred from those documents. Anthropic introduced this behavior on June 23, 2025, for the new Claude 3.5 Sonnet and Claude 3.5 Haiku, through the API feature named Citations.